**`helm upgrade` hangs or times out**

`helm upgrade` can time out on self-hosted Claude Managed Agents while the database migration's Job continues to run. Retrying right away restarts any unfinished index build, so read the logs and check the Job first, with `$server` set to the server's Deployment name:

```bash
kubectl -n cma-server get job $server-migrate
```

If the log shows no problem, a large database might only need more time. Wait for the Job to finish and then run `helm upgrade` again.